Folding a designed binder by itself, predicting a shuffled version of its sequence, and predicting the target's natural partner as a positive reference all need a structure predictor, so each is an extra complex re-prediction (step 3) run on a small FASTA file. They should be grouped into one batch instead of being launched one at a time. These are the structural controls requested by the `binder-gauntlet` skill, and the batching advice comes from the step catalogue of Binder Gauntlet, the de novo miniprotein binder guide in the anthropics/life-sciences GitHub repository.